**So design-space-explore evaluates the variants and tells me which design wins, right?**

It does not. The design-space-explore skill in Claude for Manufacturing runs no analysis. It produces two things: the CAD variants in Autodesk Fusion, and a manifest, which is a record with one row per variant describing what was generated. An analysis tool or a person then evaluates each variant and returns results. A separate skill in the plugin, `trade-study-report`, consumes those results. After handing off the manifest, design-space-explore decides nothing about the trade study; `trade-study-report` and the engineer own what happens next.